Ines coaches a youth volleyball team and has two jobs after the tournament. She wants one rally pulled out of the match footage, and she wants an end-of-season video built from her clips, team photos and a song.

The VideoDB plugin in the Claude marketplace splits these between two skills. The video-clips skill cuts clips from a video. It handles a time range, as in "cut 1:10 to 1:40" or "trim the first 30 seconds", and it also makes a highlight reel or supercut of moments matching what the user names.

The video-editor skill edits on a timeline. It edits a video or puts one together from the user's clips, photos and audio, for requests such as "merge these clips" or "add music and a title". Ines's rally belongs to video-clips, and her season video belongs to video-editor.